**I've been poking around the financial-analysis plugin in anthropics/financial-services. I assumed the `/lbo` command file spells out all the modeling steps for a buyout itself. Is that how it works?**

No, the `/lbo` command file is short and hands the job to a skill. Its main instruction to Claude is a single sentence:

```markdown
Load the `lbo-model` skill and build a leveraged buyout model for the specified company or deal.
```

So `/lbo` tells Claude to do two things: load the skill named `lbo-model`, then build a leveraged buyout (LBO) model for whichever company or deal has been specified. The target can be either a company or a deal. According to the repository's README, its agents draft analyst work product such as models for review by a qualified professional, and you are responsible for verifying outputs.